**Actor types in `created_by` (Claude Enterprise Plugins API)**

The `created_by` field names a plugin's creator in the Claude Enterprise Plugins API. A person working in claude.ai appears in this form, where `email_address` might be `null`:

```json
{"type": "user_actor", "user_id": "user_...", "email_address": "..."}
```

An API key appears in this form:

```json
{"type": "api_actor", "api_key_id": "apikey_..."}
```

Other actor types might appear as well. The whole field is `null` if no creator is recorded, which is the case for plugins synchronized from Git, for example.